Where a rollout begins depends on what is changing in a Claude Enterprise MCP tunnel on Docker Compose. A configuration edit goes into the files under `config/`. If the host needs new images, start with "Upgrade to a new release" instead, since that procedure sets them before handing you over to the rollout. Both cases are covered by "Make the change", step 1 of the no-gap method, which keeps a single host serving by bringing up a second Compose project while the first still runs.